Finding out how a stored file changed, rolling it back to an earlier point, or redacting past content is possible in Claude Managed Agents memory stores (public beta) because no change goes unrecorded. Creating, modifying or deleting a memory, which is a single text file in the store, leaves behind a snapshot that can't be altered, labeled with an `operation` of `created`, `modified` or `deleted`. These snapshots are called memory versions and carry `memver_...` IDs.